**Full text once, one line periodically, a notice at the end**

Repeating an entire set of mode instructions on every turn is avoided in Anthropic's orchestration mode example for Claude Platform (Python SDK, `claude-opus-5-6`). The model gets the long explanation when multiagent fan-out mode begins, a single-line reminder at a fixed interval of user turns while it stays on, and a closing notice when it is turned off. The interval restarts after each entry text or reminder. All three travel as mid-conversation system messages, available only where model and platform support them, under the names `MODE_ENTER`, `MODE_REFRESH` and `MODE_EXIT`, with `TURNS_BETWEEN_REFRESHERS` as the interval.

```python
elif self._turns_since_reminder >= TURNS_BETWEEN_REFRESHERS:
    self._turns_since_reminder = 0
    due.append({"role": "system", "content": MODE_REFRESH})
```